The standard plugin example in the plugin-structure skill of Anthropic's plugin-dev plugin, built around a Claude Code plugin called `code-quality`, names five key points of its pattern. The first is a complete manifest with all recommended metadata fields. The second is multiple components: commands, agents, skills and hooks. The third is rich skills, which carry references and examples for detailed information. The fourth is automation, with hooks enforcing standards automatically. The fifth is integration, meaning components that work together cohesively.